**`wslInheritsWindowsSettings` and HKCU policy**

`wslInheritsWindowsSettings` makes Claude Code on WSL read managed settings from the Windows policy chain once an admin source turns it on. An admin source here means the HKLM registry key or a managed settings file or drop-in under `C:\Program Files\ClaudeCode\`. Enabling it there does not bring in HKCU policy automatically. HKCU joins the chain on WSL only when HKCU also sets the key to `true`:

```json
{
  "wslInheritsWindowsSettings": true
}
```